**Preparing a workstation before provisioning the gateway**

Before running any `aws` provisioning commands, an operator should have Docker on the local machine and version 2 of the AWS CLI installed and already authenticated. The AWS account in use has to be allowed to create every resource the example calls for, including ECS or EKS compute, Secrets Manager secrets, and an internal Application Load Balancer. These items are among the prerequisites for the AWS example deployment of Claude apps gateway for Claude Code.